**Q: On Pro here. My dynamic workflows in Claude Code seem to use fewer agents than before. Doesn't medium mean about 15?**

Two changes in Claude Code 2.1.271, released September 14, 2026, could explain what you see. First, the default dynamic workflow size on Pro plans became small. That default change was stated for Pro plans specifically.

Second, the guideline for the medium size was lowered from 15 agents to 10, so the figure of 15 that you remember is the older one. A Pro user on 2.1.271 therefore started from the small size by default, and a workflow at medium size had a guideline of 10 agents. Running `claude --version` tells you whether your install includes that release.